**What conditions does a pre-existing Azure Key Vault key have to meet before Claude will accept it?**

Two conditions apply when you reuse a key as a customer-managed encryption key (CMEK) for Claude. First, its type must be supported: 256-bit `oct-HSM` (AES) or 3072-bit or larger `RSA-HSM` in a Premium vault, or 3072-bit or larger `RSA` in a Standard or Premium vault. Second, it needs the tag `anthropic-org-<ORGANIZATION_UUID>=true`, where the placeholder is your Anthropic organization ID in lowercase. Verification fails when that tag is absent.

Tagging stands in for creating a key and for nothing else. You still have to create Anthropic's service principal in your Entra tenant and assign it the "Key Vault Crypto Service Encryption User" role on the key.